**Q: Why would anyone raise `max_tokens` when trying to optimize cost? I keep it low to save money.**

Raising `max_tokens`, the Claude API's output cap, is a quality lever and doesn't save money by itself. It appears among Anthropic's cost levers because the extra room didn't make solved work pricier: at 64,000, cost per solved task did not rise, and latency was neutral.

The benefit varied. On one coding benchmark, up to 57 points more tasks were solved at 64,000. On another there was no gain. So test a higher cap on your own tasks and watch cost per solved task. If fewer output tokens is the goal, asking for shorter answers is the lever that showed a saving, about 13%.